**Who's allowed to set up a Claude smart report? Only the account owner?**

More people than the owner can do it. On Claude Enterprise, the person who chooses what a smart report covers can be a Primary Owner, an Owner, an Admin, or someone whose custom role includes analytics view access. An analyst who isn't an Admin can therefore define a report if their custom role has that access. This person picks the team, the time range (up to the last 28 days), the products, the focus areas and any custom questions. Smart reports are off by default, so they first have to be enabled in the organization's settings.